**"Open external link" confirmation**

The "Open external link" confirmation was removed for most links to other websites in Claude Desktop v5.1231.0 (2026-11-10), on third-party deployments too. No setting brings it back. It continued to show for some links, such as private IP addresses, names ending in .local or .internal, punycode (xn--) host names, and email or phone links.